**Checklist: chemistry, surface and stability items in binder-gauntlet Part B**

Part B of the binder-gauntlet skill (anthropics/life-sciences, Anthropic's GitHub repository) profiles the developability of each designed binder. A bundled script, `sequence_profile.py`, produces the sequence-level table. On first use in a new environment, this command should end with "self-test passed":

```bash
python3 "${CLAUDE_SKILL_DIR}/scripts/sequence_profile.py" --self-test
```

- **B1, chemical liabilities.** List each with its solvent exposure and whether it lies in the interface: deamidation (NG ≫ NS > NT/NN), Asp isomerisation (DG, DS), Asp-Pro, exposed Met/Trp (oxidation), N-X-S/T sequons, free Cys and N-terminal Gln.
- **B2, charge.** Give pI, net charge at pH 7.4, the largest positive and negative surface patches, and the interface His count as a sign of pH sensitivity.
- **B3, hydrophobic surface.** Give the largest hydrophobic patch and a SAP-like score, once for the binding face and once for the rest. The interface may be hydrophobic, but the free surface should not be.
- **B4, aggregation.** Find aggregation-prone stretches with a sliding-window hydrophobicity/β-propensity heuristic, or with Aggrescan3D, CamSol or TANGO if installed and licensed where required. Note low-complexity and poly-ion runs.
- **B5, protease exposure.** List canonical trypsin, chymotrypsin and Asp-N sites located in loops with high SASA (solvent-accessible surface area).
- **B6, stability proxies.** Report monomer pLDDT, design-vs-refold RMSD, inverse-folding or language-model log-likelihood, and helix capping and buried-polar sanity. Do not rank designs on these, because de novo miniproteins are typically hyperstable (Tm > 70–90 °C) and the item is only a sanity check.
- **B7, designability.** Measure how much of the sequence an inverse-folding model recovers from the designed backbone, and count the alternative sequences that refold to it.